**Q: I've been using `any` for messy API responses and letting the compiler infer what my async functions return. I assume the mcp-builder checklist is fine with that?**

No, both habits fail it. The Node/TypeScript MCP server guide in the mcp-builder skill (anthropics/skills repository), which covers v1 of `@modelcontextprotocol/sdk` and applies only to projects already on v1, has a checklist item reading "No use of `any` type - use `unknown` or proper types instead". Replace each `any` with `unknown` or with a real type. A second item requires every async function to declare an explicit `Promise<T>` return type, where `T` is the type the promise resolves to, so inferred return types don't satisfy it.